**Q: All my code edits for `anthropic` 1.x are in, but pre-commit won't run cleanly. What's left before I can call this done?**

Pre-commit hooks may need the new packages installed before they can run, so check that first. Beyond the call-site edits, the upgrade to the `anthropic` Python SDK 1.x is complete when these hold:

- The `anthropic` requirement points at 1.x, written in the pin style your project already uses.
- The lockfile (`uv.lock` or `poetry.lock`, for example) has been regenerated.
- The new packages are installed in the environment.
- The project runs on Python 3.10 or later, the minimum for 1.x.

To confirm the install:

```bash
python -c "import anthropic, httpx2; print(anthropic.__version__)"
```